A recruiting agency runs candidate interviews on Zoom, and its developer, Tomás, wrote an in-meeting scheduling app. He asks how candidates who join from outside will show up in his app, since many have no Zoom account and none have installed it.

The Guest Mode example in the Zoom plugin, found in Anthropic's knowledge-work-plugins repository, answers this directly. When a meeting has external guests, meaning non-Zoom users or users who haven't installed the app, they enter the Zoom App in an unauthenticated state.

Guest mode lets the app request authorization from those people progressively. Tomás can show a candidate a limited view first, place an authorize button beside it, and upgrade the interface to full access after the candidate authorizes the app and his backend exchanges the returned code for tokens.